**Q: Which budget control on Claude Platform actually reduces what I pay per task? And does it cut the model off at the limit?**

Task budgets are the one that saves money. A task budget is a token budget that the model can see, so it paces its work to fit.

It does not act as a cutoff. The budget is advisory: it steers the model and does not stop it, so you need to verify on your own workload how well the budget is followed. Hard limits come from other controls, such as a Managed Agents session budget, which is a hard dollar stop but saves nothing per task. Task budgets are in beta, require streaming, and are not available on every current Claude model.